**Two identical IDs in the deletion response: which to use**

A successful call to `DELETE /v1/compliance/apps/projects/documents/{document_id}` in the Claude API's Compliance API returns the deleted project document's ID twice, in two fields whose values always match. The one to read is `claude_project_document_id`. The duplicate, named `id`, is deprecated, so code that parses responses from the Delete project document endpoint should move off it. The endpoint itself performs a permanent hard delete of the document.